Six points separated a low-cost Claude model from a much more capable one on graduate-level questions: 85% against 91%. The comparison, made by Anthropic on October 7, 2026, left each model at default effort and treated refused questions as misses. The higher figure rises to 93.5% once only answered questions are counted, so the scoring rule should be quoted with the number. The 85% belongs to Claude Haiku 5.5 working alone, the 91% and 93.5% to Claude Opus 5.5, and the test was the 198-question Diamond subset of GPQA.